`enable-outbound-web-identity-federation` and `get-outbound-web-identity-federation-info` are the two `aws iam` subcommands that prepare an AWS account for Claude Platform on AWS. Run them in this order:

```bash
aws iam enable-outbound-web-identity-federation
aws iam get-outbound-web-identity-federation-info
```

The first turns on outbound web identity federation and is needed once for each AWS account. The second verifies the setting and retrieves the account's issuer URL. An `[ERROR] (FeatureEnabled) ... already enabled` reply to the first command means the account has the setting on, so you can move ahead.